**Exercise: accept or reject these email values for self-hosted Claude Managed Agents**

A self-hosted Claude Managed Agents server sends risk detection alerts through an SMTP server. Assume a Docker Compose deployment and an SMTP certificate issued for `smtp.example.com`. Judge each item, then compare with the answers.

1. `mail.host`: `smtp.example.com:587`
2. `mail.host`: `smtp`
3. `mail.host`: `smtp.example.com`
4. `mail.recipients` entry: `On-call <oncall@example.com>`
5. `console.url`: `http://cma.example.com`
6. `console.url`: `http://localhost`
7. `console.url`: `https://cma.example.com/alerts`
8. Environment variable for the SMTP password: `CMA_MAIL_PASSWORD`

**Answers**

1. Reject. The host setting takes a hostname or IP address with the port left off. Ports have their own setting, `mail.port`.
2. Reject. Docker Compose deployments call for the full hostname, and the SMTP server's certificate must match whatever `mail.host` contains.
3. Accept. The name is complete, carries no port and agrees with the certificate.
4. Reject. Recipients are plain addresses, so write `oncall@example.com`. The sender in `mail.from` can't have a display name either.
5. Reject. This address, where people open the server's console, needs `https`.
6. Accept. `localhost` and loopback addresses are the sole cases in which plain `http` works.
7. Reject. The scheme is right, but `/alerts` is a path, and `console.url` can't have one.
8. Reject. The dot in `mail.password` turns into two underscores, giving `CMA_MAIL__PASSWORD`. The same pattern of a `CMA_` prefix, capitals and a double underscore yields `CMA_MAIL__HOST`, `CMA_MAIL__PORT`, `CMA_MAIL__FROM`, `CMA_MAIL__RECIPIENTS`, `CMA_MAIL__USERNAME` and `CMA_CONSOLE__URL`.